**What a profile file's `workspace_id` and `organization_id` settings do for Terraform**

A profile file's `workspace_id` setting names the workspace to sign in to. It is part of the credential, like the file's organization setting and the federation environment variables `ANTHROPIC_ORGANIZATION_ID` and `ANTHROPIC_WORKSPACE_ID`. None of these supplies a value to the Anthropic Terraform provider's own arguments. The provider takes `organization_id` and `workspace_id` from the provider block and from no other place.